"Is this what everyone else measures?" A clinical operations lead is reviewing a draft late-stage diabetes study, and she cannot tell whether its main outcome measure is conventional or unusual. Reading a handful of familiar studies has not settled the question.

The ClinicalTrials.gov connector in Claude lets her benchmark the choice against the NIH/NLM trial registry. She connects it under Settings > Connectors, then names the disease area and the phase in her prompt:

```
What are the most common primary endpoints used in Phase 3 diabetes trials?
```

An endpoint is an outcome measure of a trial. The connector's `analyze_endpoints` tool suits this question because its aggregate mode identifies common endpoint patterns across multiple trials in a therapeutic area. Its other mode, single-trial analysis, returns all endpoints for one NCT ID, the identifier of a specific registered trial.